**Matching a custom video project to a Zoom Video SDK platform**

A headless bot, or a job that captures or injects raw media, belongs on the Linux option of the Zoom Video SDK, with details linked at `video-sdk/linux/linux.md`. Custom video in a browser belongs on the Web option, linked at `video-sdk/SKILL.md`. For iPhones and iPads the option is iOS, for Android devices it is Android, and for desktop applications it is Desktop, but none of those three comes with a linked guide. This five-way mapping appears in the custom video guide of the partner-built Zoom plugin for Claude.